**`query_engine.query()` and `response.response`**

`query_engine.query("...")` runs a question through a LlamaIndex `RouterQueryEngine`, and `response.response` holds the answer text. The Claude Cookbook RouterQueryEngine notebook (March 1, 2024), in Python with its LLM set to Claude Opus 5.5, tested two questions. "What is the summary of the document?" went to query engine 0, the summary tool. "What did Paul Graham do growing up?" went to query engine 1, the vector tool.

```python
from IPython.display import HTML, display

response = query_engine.query("What is the summary of the document?")
display(HTML(f'<p style="font-size:20px">{response.response}</p>'))
```